**What the background reviews add to the bill**

A freelancer named Kofi pays for Claude Code with his own Console API key. He enabled the notes that point out things he may have missed and wants to know what they cost.

The notes come from the "You should know" mod, a built-in plugin that is off by default (v2.1.287 or later). While it is on, a side agent runs checks as background requests to the session's model. They count toward plan usage limits or, in Kofi's case, API costs.

Each check sends the conversation so far with its tool results, followed by the mod's instructions and the text of recent notes. The conversation part is read from the session's prompt cache on the same terms as Claude's own next request. The instructions, several thousand tokens long, and the side agent's reply are billed in full on every check.